**Questions a team asks before connecting self-hosted Claude Managed Agents to its own tools**

*How do we get the product?*
Access to self-hosted Claude Managed Agents is requested by contacting your Anthropic account team.

*What lets an agent act in our other systems?*
Model Context Protocol (MCP) servers do. An MCP server supplies tools for working in another system, such as an issue tracker. Two situations call for one: agents need to read or update data in a service that the team uses, or the tools that agents need are internal and reachable only from your network.

*Do internal tools require an MCP tunnel?*
No. The self-hosted server makes its MCP connections from inside your network, so agents can use internal tools without a tunnel.

*Can a fresh install reach any MCP server?*
It can't reach any. Connections go only to hosts on the server's allowlist, and that list is empty at the start. Hosts are added under `mcp.allowed_hostnames` in the settings file.

*What does a developer see when a host hasn't been allowed?*
Saving the agent fails. The response is a `400` error whose message names the host:

```
MCP server URL host "{host}" is not allowed
```

*Where do OAuth tokens go?*
For an MCP server that uses OAuth, the tokens are stored in a vault credential of type `mcp_oauth`. The self-hosted server accepts that credential only when it has an encryption key or a secret manager, and refuses it otherwise. Both the Kubernetes install and the Docker Compose install set the encryption key.